**New here. Is there somewhere I can see when MCP groups meet?**

Yes, the Model Context Protocol (MCP) project keeps a meeting calendar at meet.modelcontextprotocol.io. It lists the project's open group meetings and maintainer meetings, so check it to find out when a meeting is scheduled.

The agendas and notes are kept elsewhere. Those are in GitHub Discussions on the modelcontextprotocol/modelcontextprotocol repository, in the Meeting Notes categories. For real-time conversation with a working group or interest group, use that group's channel on the MCP Contributor Discord at discord.gg/modelcontextprotocol.